Before connecting Claude to her bakery's ordering data, hobby programmer Amira wants a throwaway test: the smallest possible function Claude could call, so she can learn the pattern without distractions.

A tool that adds two numbers fits. In version 1 of the MCP Python SDK, the official Python library for Model Context Protocol servers, it is written like this:

```python
from mcp.server.fastmcp import FastMCP
from pydantic import Field

mcp = FastMCP("DocumentMCP", log_level="ERROR")

@mcp.tool(
    name="add_ints",
    description="Add two integers together",
)
def tool_fn(
    a=Field(description="First number to add"),
    b=Field(description="Second number to add"),
) -> int:
    return a + b
```

The decorator gives the tool its name, `add_ints`, and a description. Each `Field` explains one parameter, and the function returns the sum. From this definition the SDK generates the full tool schema for Claude. Amira should install `"mcp[cli]<2"`, since version 2 renamed `FastMCP` to `MCPServer`.